**Q: I've been through the policy, the region, the key state, and my permissions, and the key still won't attach on Claude Platform on AWS. Is there a log that shows what's being denied?**

CloudTrail has it. In the AWS account that holds the key, find the denied `kms:` event. The event shows the calling principal, which tells you whose call was refused. For cryptographic calls, it also shows the encryption context, which you can compare with the conditions in your key policy.

This is the step to take for a customer-managed encryption key (CMEK) once the usual causes are ruled out, including a policy mismatch, a workspace left out of the policy, or an `aws:SourceAccount` condition. After you fix what the event reveals, click **Save** again to retry the attach.